Reaching a working research analyst at http://localhost:3000 takes a short manual sequence. Dependencies come first with `npm install`, then `cp .env.example .env` creates the settings file, which takes an `ANTHROPIC_API_KEY` unless `ant auth login` has already been run. The agent and environment are created once:

```bash
npm run setup   # paste the printed IDs into .env
npm run dev
```

The second command starts the app for the browser. This is the do-it-yourself path for the Chat SDK × Claude Managed Agents quickstart in the anthropics/claude-quickstarts repository.